`prospect` is a component of the Lusha plugin in the Claude marketplace. It builds a targeted list of contacts or companies from Lusha, a B2B database and sales intelligence platform, and returns verified phone numbers alongside emails. Its description says to use it for requests such as "find me [title] at [company type]", where the user names a job title and a kind of company.